**Gateway SSO IdP (OIDC)**

**Gateway SSO IdP (OIDC)** is a field on the **Connection** page of the Enterprise Admin Console for Claude Desktop 3P. For an LLM gateway used with your identity provider, set **Credential kind** to **Interactive sign-in** and fill the field with your issuer URL and client ID. Claude Desktop then sends the user's token to the gateway on every request, and the gateway validates it. For a gateway that runs its own sign-in, such as a Claude apps gateway, keep **Interactive sign-in** but leave the field empty.